**Keeping older Claude Code versions from skipping the required sign-in**

Some earlier versions of Claude Code ignore `enforceAnthropicSignIn`, the managed setting that makes the organization sign-in mandatory. An administrator blocks them by setting a version floor such as `"2.1.336"` with the managed setting `requiredMinimumVersion`. Release channels need attention first: anyone on `stable` is locked out of Claude Code until `stable` catches up to that version, so those developers should switch to `latest` beforehand. A computer that also runs Claude Desktop on the organization's provider shouldn't get this key.